Self-hosted sandboxes in Claude Managed Agents keep tool execution and the sandbox filesystem on infrastructure that you control. Attached memory stores are handled differently: Anthropic continues to store their contents, which are copied to your sandbox for the session. Managed Agents also respects the workspace geo configured in the Claude Console, the setting that governs where data is stored at rest and where endpoint processing occurs.